**Design note: the permission checks around Claude Code worktrees**

A git worktree gives a Claude Code session its own working directory and branch. Three checks govern how a session gets into one.

**Trust at launch.** An interactive session started with `--worktree` needs a trusted directory, and Claude Code exits with an error otherwise. Running `claude` there once and accepting the trust dialog settles it. Runs of `claude -p --worktree` are exempt, but the exemption ends when `--restricted` is passed too.

**Approval for outside paths.** Claude enters worktrees mid-session with the `EnterWorktree` tool. If the destination lies outside the repository's `.claude/worktrees/` directory, Claude Code asks you first. Such a move relocates the session's working directory, its write access, and project configuration including `CLAUDE.md` and settings. The prompt persists despite an `EnterWorktree` permission rule or a "don't ask again" choice, and `bypassPermissions` mode is the sole way to skip it.

**A setting that disables the tools.** Turning on `permissions.blockWritesOutsideWorkingDirectories` causes Claude Code to drop `EnterWorktree` and `ExitWorktree` or reject calls to them. Interactive work continues through `claude --worktree`. Background sessions are affected more: their edits in the main checkout are refused until they call `EnterWorktree`, which they lack. Three routes let them edit:

- starting with `claude --bg --worktree`
- setting `worktree.bgIsolation` to `"none"`
- having Claude edit in a worktree made with `git worktree add` beneath the session's starting directory

Reversing the setting takes three moves: list the loaded setting sources with `/status`, remove the key from each file that sets it, then restart Claude Code. Where managed settings set the key, ask your administrator whether the policy should change.